**Q: I'm new to selling software to banks and funds. Did Kepler add its compliance features after it landed financial customers, or earlier?**

Earlier. Kepler, the startup behind the Claude-powered research platform Kepler Finance, built three things into its platform from the start: full audit logging, siloed customer environments and end-to-end provenance. Anthropic's April 30, 2026 article "How Kepler built verifiable AI for financial services with Claude" gives the reason, which is that financial institutions require compliance infrastructure before they engage. Provenance here means that a number can be followed back to where it came from. In Kepler Finance, an analyst can trace each figure with a single click to its exact line item, highlighted in the source document.